Currency conversion is a custom tool in a budgeting app for backpackers. Claude calls it for single amounts, but the developer now wants a sandboxed script to convert an entire trip's expenses in a loop, without losing the one-off calls.

In the Claude API, the `allowed_callers` array on the tool definition accepts any combination of these values:

- `"direct"`: the model can call the tool directly in a `tool_use` block. This is the default when `allowed_callers` is omitted, which describes the app today.
- `"code_execution_20260120"`: code running inside a `code_execution_20260120` or later sandbox can call the tool.

Listing both values covers the two uses:

```json
"allowed_callers": ["direct", "code_execution_20260120"]
```

Since the converter is user-defined, it can't list the code execution caller while also setting `strict: true`.